A Go program working with Claude Managed Agents may want an overview of its environments or the record of one in particular. Fetching one requires its ID, which has the form `env_...`, whereas the overview needs no ID. The Anthropic Go SDK serves both needs in its beta namespace: retrieval by ID is `Environments.Get`, and enumeration is `Environments.List`.

```go
// One environment, by ID
env, err := client.Beta.Environments.Get(ctx, environment.ID, anthropic.BetaEnvironmentGetParams{})
if err != nil {
    panic(err)
}

// The list of environments
environments, err := client.Beta.Environments.List(ctx, anthropic.BetaEnvironmentListParams{})
if err != nil {
    panic(err)
}
```